A comparison built on typical tasks misses the ones that set your Claude Platform bill, namely those the cheaper model gets wrong. Each such failure is paid for up to three times: the tokens of the failed attempt, the retry, and any downstream cost of the failure. To capture this, compare Claude models on the most difficult tenth of your workload. That practice is pricing the tail instead of the median.